# Decision guide: poll, push or webhook in MCP Events

MCP Events, a Beta extension of the Model Context Protocol (MCP), delivers upstream events to subscribed clients in three modes. Three exist because deployments have conflicting limits. Holding one connection per subscriber is impossible for a serverless server, callbacks can't reach a client behind NAT, and polling is a poor choice for a cost-sensitive client.

**Is the server stateless or serverless, or is the client simple? Use poll.** The client calls `events/poll` with `{name, arguments, cursor}` and gets back `{events, cursor, nextPollMs}`. A cursor is a position in the event stream, and it is `null` on the first call. The client waits `nextPollMs`, the interval that the server recommends, and then polls again with the cursor it was given. The server keeps no per-client state.

**Is the server local (stdio), or does the client stay connected? Use push.** The client opens a long-lived `events/stream` request and leaves it open. Events arrive on it as notifications.

**Is the server remote, or is the client unable to hold a connection? Use webhook.** The client registers a callback URL, which must be `https`, through `events/subscribe`. The server then POSTs signed events to that URL under a TTL (time to live) that can be renewed.

## Who makes the choice

The server decides first. For each event type it lists any non-empty subset of the three modes, and none of them is required. The client SDK selects from that list a mode that it is able to use.

When several listed modes are usable, SDKs typically rank them in this order:

1. Webhook, when the client has a callback endpoint
2. Push
3. Poll

That ranking is a default tendency, and a client can override it for an individual subscription.